**`value.isStreaming` on Claude Code's own `http.fetch` requests**

`value.isStreaming` is a field of the `value` that `next(e)` resolves to in a mod's `http.fetch` hook, for requests Claude Code makes itself. It is `true` because Claude Code reads the response body on its own, which leaves `value.text` empty. Use `value.status` and `value.headers` for information about the response. A hook that wants to answer with its own `text` returns a `value` that omits `isStreaming`. The field requires Claude Code v2.1.321 or later, and where the built-in guard is loaded the mod must count as the organization's.